# Listing SSH hosts and hiding deprecation warnings in Claude Desktop

Administrators who want an allowlist of SSH hosts, or who want configuration deprecation warnings hidden from users, got a setting for each in Claude Desktop v1.40609.0 (2026-08-27). The allowlist is an array of strings and shipped as a Beta feature under the MDM key `sshHostAllowlist`, with the JSON path `codeSurface.sshHostAllowlist`. Hiding the warnings is a boolean switch under the MDM key `disableConfigDeprecationWarnings`, found at `appearance.disableConfigDeprecationWarnings` in JSON. Nothing in the configuration changed three days later with v1.40609.1 (2026-08-30), so both keys date from v1.40609.0.